A product designer for an online cooking school has mocked up a class page with no row of buttons under the video and no details panel. She asks the front-end developer whether the embedded meeting can be stripped down that far.

The developer can't answer until one thing is settled. For Zoom Meeting SDK Web questions about "hide UI", "toolbar" or "meeting info", the Zoom plugin in Anthropic's knowledge-work-plugins repository says to first confirm which view is in use. Its reference "Forum-Derived Top Questions (Meeting SDK)" gives the reason: some UI changes are possible in only one of the two views, and some are not supported at all. The views are Client View (CDN, `ZoomMtg.*` callbacks) and Component View (npm, `ZoomMtgEmbedded.createClient()`, promises). Looking at which of those names appears in the code identifies the view.